`compact-2026-09-04` is the Claude API beta that enables on-demand compaction. It matters for preserved thinking, where a replayed `thinking` block must pass a prefix check confirming that the conversation before it is unchanged. Turns retained behind an on-demand compaction block keep thinking that verifies. With the beta absent, the thinking in turns left over from a client-side sliding window or keep-tail compaction cannot verify. One condition applies to sliding windows: under the beta they must summarize the old turns, since only dropping them does not preserve the thinking.